A new administrator, Jonas, inherits an organization containing an entry called `ci-deploy-bot`. It is clearly not a colleague, and he wants to know what it is and where to look for what it is authorized to do.

In the Claude API, that entry is a service account: a named non-human identity within the caller's organization. A service account is a pure identity, consisting of a name plus an organization. Authorization lives on whatever references it, namely federation rules.

So Jonas should examine the federation rules that target `ci-deploy-bot`. The same relationship matters if he decides to retire it. The Archive Service Account endpoint, `POST /v1/organizations/service_accounts/{service_account_id}/archive`, answers with HTTP 400 while any live (non-archived) federation rule still targets the account, so those rules must first be archived or pointed at another service account.